Every action taken on Brightcove from Claude runs under the permissions of the Brightcove account that signed in, and that sign-in uses OAuth 2.0. Before connecting, a user needs the MCP server enabled on their Brightcove account, along with an MCP client able to handle remote servers with OAuth. These are the requirements that the Claude marketplace listing gives for the Brightcove MCP server.